**Progress updates from an async tool: which one decides the call's state?**

My export tool on the Claude API is an async tool, and it has sent three `tool_result` blocks so far. Threshold compaction (beta, `compact-2026-01-12`) just returned a `compaction` block. Do I check all three results or only the first?

*Answer:* Check the last one before the block. An async call can have several `tool_result` blocks, and it counts as running at the `compaction` block when the latest result ahead of that block has `status: "running"`. Earlier results don't decide it. The state matters because a call that was running at the block needs the original messages before the block kept in your requests. Without them, the API can't pair its later results with the call.